**The 3:1 contrast rule for Claude Code mod message styles**

A message style, the `style` object that a Claude Code mod passes to `$.theme.set` for the Claude Desktop app's Code tab, needs at least 3:1 contrast between text and its background. Below that ratio, the affected message, heading, or tool row is drawn in the app's own colors instead. `$.theme.set` reports no error in this case, so catching and logging errors won't reveal it. Choose text and background colors that are further apart, then look at the result in both light mode and dark mode.